**Questions and Answers on Verification in the Agent SDK Dev Plugin**

*What is being verified, and by what?*
Agent SDK Dev is a plugin on the Claude plugin marketplace for developing Claude Agent SDK applications. It contains verification agents, whose role is to check such an application and report what they find.

*How does a developer start the checks?*
After development, the developer asks Claude to "Verify my Agent SDK application". That request sets off a comprehensive set of checks, and the developer gets back a detailed report that includes recommendations.

*Which parts of the application are examined?*
The agents look at how the SDK is installed and how the environment is set up. In the code, they check for correct usage patterns, import structures and error handling, and for TypeScript they check type safety. Documentation is examined as well.

*What overall verdicts are possible?*
There are three. An application is rated PASS, PASS WITH WARNINGS or FAIL.

*Does the developer receive anything beyond that verdict?*
Yes. The overall status is accompanied by specific recommendations from the verification agents, and those recommendations reference the official SDK documentation.

*How many installs has the plugin recorded?*
The install count shown on the Claude marketplace listing for Agent SDK Dev was 66,631.